**Audit worksheet: inspecting the policy on an AWS KMS key meant for Claude**

Customer-managed encryption keys (CMEK) let Claude Platform or Claude Enterprise use a key from your AWS KMS account. The key policy is where Anthropic's access is granted, so compare the live policy with this template:

```json
{
  "Version": "2012-10-17",
  "Statement": [
    {
      "Sid": "AccountRootAdmin",
      "Effect": "Allow",
      "Principal": {"AWS": "arn:aws:iam::<AWS_ACCOUNT_ID>:root"},
      "Action": "kms:*",
      "Resource": "*"
    },
    {
      "Sid": "AllowAnthropicCMEKCrypto",
      "Effect": "Allow",
      "Principal": {"AWS": "arn:aws:iam::915198916910:role/anthropic-cmek-client-us"},
      "Action": ["kms:Encrypt", "kms:Decrypt"],
      "Resource": "*",
      "Condition": {
        "StringEquals": {
          "kms:EncryptionContext:anthropic:org_uuid": ["<ORGANIZATION_UUID>"]
        }
      }
    },
    {
      "Sid": "AllowAnthropicCMEKDescribe",
      "Effect": "Allow",
      "Principal": {"AWS": "arn:aws:iam::915198916910:role/anthropic-cmek-client-us"},
      "Action": "kms:DescribeKey",
      "Resource": "*"
    }
  ]
}
```

1. **Anthropic's actions.** The template gives Anthropic's IAM role `kms:Encrypt`, `kms:Decrypt` and `kms:DescribeKey`. The wildcard `kms:*` belongs to your own account root.
2. **Origin of the role ARN.** It must be the ARN that Anthropic publishes in its documentation. Reject any ARN that arrived in an email or a chat message.
3. **Organization condition.** The crypto statement must keep `kms:EncryptionContext:anthropic:org_uuid`, filled in with your Anthropic organization ID. Verification fails when the condition is removed.
4. **Wizard leftovers.** For a key made in the AWS KMS console, this policy should have overwritten the wizard's policy completely. Key administrators, key users and **Other AWS accounts** are meant to be left blank, because the policy already grants what is needed.
5. **Legitimate differences.** Two departures from the three statements are expected. A list of workspace compartment IDs confines the key to those workspaces. A policy that replaced an earlier one on a key already protecting Claude data needs one additional statement.